**How Anthropic API use is paid for**

A program that makes a request to the Anthropic API needs an API key, which is a secret credential. Keys are created in the Claude Console, the site where a developer signs in to manage keys and API credit. Someone without a Console account creates one first.

A Claude plan is a subscription such as Max, Ultra or Team. API use is billed apart from it, so a person who already pays for Claude can still be asked by the Console to add credit.

The two do connect in one way. Max, Ultra and Team plans come with monthly API credits. A subscriber claims those credits by linking a Claude Console organization to the plan.

The place to see how much credit is available is the Billing page of the Claude Console, and the same page is where credit is added when there is none. Having a key and having credit are independent conditions. The Console lets a user create a key with no credit at all, but requests fail until credit has been added. A developer preparing a first API call therefore confirms two things: that a key exists, and that the Billing page shows credit.